**Size limits of user profile `metadata`**

The `metadata` map on the Claude API's Update User Profile endpoint (`POST /v1/user_profiles/{user_profile_id}`) holds key-value pairs that are merged into a user profile's stored metadata. Three limits apply to it:

- a maximum of 16 keys
- keys up to 64 characters
- string values up to 512 characters

A 600-character value is over the limit, and so is a 70-character key.